Effort is the setting that controls thinking depth on Claude Opus 5.6, Claude Sonnet 5.6 and Claude Opus 5.5, where thinking is always on. The Claude Java SDK sets it through `.outputConfig(OutputConfig.builder().effort(...))`. When no effort is given, these three models use `medium`. Claude Opus 5 differs, with a default of `high`.

```java
import com.anthropic.models.messages.OutputConfig;

.outputConfig(OutputConfig.builder()
    .effort(OutputConfig.Effort.HIGH)
    .build())
```